**Q: Our plugin for Anthropic's directory is sitting in review, and we just decided not to ship it after all. It has never been live. Do I have to wait for a decision before I can cancel?**

You don't need to wait. Open the plugin from **Submissions** in the developer portal at claude.ai/directory/manage and select **Withdraw submission**, which you'll find in the page header or on the **Settings** tab. The submission leaves your list and drops out of scanning and review, and nothing is published.

That control applies to a submission that is in review and was never published. A plugin that is already live uses **Delist plugin** instead. Keep in mind that the withdrawn submission still counts toward the limit of 10 submissions per 24 hours.